Querying freebusy information for a set of Zoom calendars has no dedicated freebusy scope in the Zoom plugin's listing. The endpoint reuses the pair that covers listing events, `calendar:read:list_events` or `calendar:read:list_events:admin`. Retrieving the color definitions used for calendars and events is handled differently, through `calendar:read:color` or its `:admin` form, `calendar:read:color:admin`. Both Zoom Calendar mappings appear in `granular-scopes.md`, the granular OAuth scopes reference that the Zoom plugin carries in Anthropic's knowledge-work-plugins repository.